Three `workflows` keys in the settings file of a self-hosted Claude Managed Agents server limit spending on dynamic workflows (beta), where an agent-written script starts many agents as a workflow run:

* `workflows.max_live_threads_per_run`: agents working at once in each new run.
* `workflows.max_live_threads`: agents working at once across all of a session's runs.
* `workflows.max_agents_per_run`: agents that each new run can start.

Lower the first two for a smaller overrun of the session budget and the third for smaller runs. After editing the settings file, apply the change.